**Checking my understanding: usage of Claude Models on Google Cloud (Anthropic managed) counts against our Google Cloud commitment?**

Yes. Anthropic states that usage of Claude Models on Google Cloud (Anthropic managed) draws down your Google Cloud commitment and is billed on a single Google Cloud invoice. Access works through Google Cloud too, since your team uses its existing Google Cloud IAM (identity and access management) credentials. Credentials and billing therefore come through Google Cloud, while Anthropic operates the platform itself. Anthropic gives these terms on its page for the November 17, 2026 webinar "Build Agents with the Claude Platform on Google Cloud," which lists getting started with existing IAM credentials and Google Cloud billing among its topics.